`group.id`, the `rlg_` identifier nested in each Rate Limits API entry's `group` object, never changes. A given rate limit group has the same value in every Claude organization and on every workspace override. That makes it the field for matching entries across organizations or against an internal catalog. Two alternatives are unstable: the entry's own `id` differs for each organization, and `models` changes when Anthropic moves a model between groups.